Error reports pile up in Sentry faster than Aisha, the only on-call engineer at her startup, can sort them. She wants them triaged regularly, but she has no wish to keep a server running just to start the job.

The Managed Agents: Sentry quickstart in Anthropic's claude-quickstarts repository is a scheduled Sentry triage agent built on Claude Managed Agents. Its deployment starts a session on a cron schedule with no host process, which removes the server she was dreading.

The project demonstrates two more pieces. Sentry's Agent Plugin provides guided setup. A refreshable MCP OAuth credential is persisted in a vault and is used for issue triage and for Seer root-cause analysis.